Suppose an application passes the same transport to the Anthropic client and to its other `httpx` code, or uses the same exception types for both. Or suppose it relies on APM tracing or an HTTP mocking library that works by patching `httpx`. Because `anthropic` Python SDK 1.x runs on the `httpx2` fork, such applications are better served by one process-wide redirect from `httpx` to `httpx2` than by per-module import edits. That redirect is `httpx2.alias_httpx()`.